**I'm scripting a change so an agent we already run on Bedrock waits for approval. Is one update call enough, or should the script verify?**

Build in the verification. For Claude Managed Agents on Amazon Bedrock (beta), the agent edit goes like this:

1. Read the agent.
2. Update it with `{"type": "always_ask"}` as the toolset's permission policy and on each `configs` entry that shows a different policy.
3. Read the agent back.
4. If any entry still shows another policy, update again with `{"type": "always_ask"}` on that entry.

Each of those updates replaces `tools` (C#, Go: `Tools`), so resend all that you want to keep both times; dropping an entry that disables a tool can enable it. Coordinators that list the agent, existing sessions, and new sessions that name an older version or override tools need separate handling.